A travel itinerary app suddenly gets its whole request rejected on the twelfth step of a browsing session, with no reply from Claude at all. The developer inspects the newest message, finds it correct, and starts rewriting the prompt.

Request validation is the better place to look. For the browser use tool, the Claude API validates the `browser_toolset_20260801` entry in `tools` along with every `tool_use` and `tool_result` block belonging to the toolset's member tools, such as `navigate` and `left_click`, throughout the conversation. If any of them is malformed, the API returns an `invalid_request_error` before Claude runs. The developer should therefore check the toolset entry and the earlier turns as well as the latest one.

The `model` value is another possible cause. A model that doesn't support `browser_toolset_20260801` produces the same error, so it is worth confirming a supported model such as `claude-opus-5-6` or `claude-sonnet-5-6`.